**Administering Claude Tag from TypeScript**

Managing an organization's Claude Tag Slack channels, Slack workspaces and bundles in code goes through API endpoints that share the prefix `/v1/organizations/claude_tag/`. A program written with the Anthropic TypeScript SDK reaches them through the resources `slackChannels`, `slackWorkspaces` and `bundles`. All three are beta and hang from one namespace, `client.beta.organization.claudeTag`.

```typescript
const claudeTag = client.beta.organization.claudeTag;

await claudeTag.slackChannels.list({ ...params });
await claudeTag.slackWorkspaces.list({ ...params });
await claudeTag.bundles.list({ ...params });
```